A senior fund accountant has been told to set up Claude to help finish the monthly books. He wonders whether he must build everything from a blank page, including how to draft entries, match records, and explain why figures moved.

He has something to begin from. In its account of a fund's month-end close, Anthropic's guide "The AI investment firm" names Anthropic's finance plugin as a starting point for three tasks: journal entries, reconciliations, and variance analysis.

The firm's own process also has a place in the setup that the guide describes. The finance team saves its month-end checklist as a skill, and Claude works through it using the firm's books or shadow books and the fund administrator's extracts. Claude's output, including the draft journal entries and the variance commentary, is prepared for the team to review.